**Q: We embed the Anthropic Sandbox Runtime as a library in our own tool. When a network rule says a request should be asked about, who actually gets the question? And what evaluates a `when` on a rule entry?**

Your code handles both, through two callbacks that library consumers of the Sandbox Runtime (srt) supply. `network.ruleCallbacks.ask` answers the network requests that are asked about, such as a request to a host in `network.allowRead` or `network.allowWrite` that neither list covers. `ruleCallbacks.holds` judges a rule entry's `when`.

Without these callbacks, both cases are refused. A request that would be asked about does not go through when nothing is there to answer, and the same applies when nothing is there to judge a `when`.